A platform that registers a customer with `POST /v1/user_profiles` on the Claude API, and leaves out details such as an email hash, still gets those keys back with a `null` value. The keys are `account_status`, `country`, `email_hash`, `entity_type`, `name_hash`, `onboarded_at` and `reference_id`. Whatever values they hold are the platform's claims about its customer, not facts Anthropic has checked. These seven keys make up the returned `UserProfile` object's `external_user_details`, which the legacy beta headers `user-profiles-2026-03-24` and `user-profiles-2026-08-18` do not return.